**A slide needs a footnote**

Before presenting a Claude budget for a hotel concierge chatbot, a developer wants to footnote the savings figures she quoted, saying who measured them and which prices apply.

The figures come from Anthropic's guide "Optimizing for cost and intelligence" for Claude Platform. Anthropic ran the benchmarks internally, except where an individual benchmark reference says otherwise. A result on a public benchmark such as GDPval is therefore normally Anthropic's own run and not a number copied from the paper. Costs are in US dollars and, unless noted, use the list prices that applied when that benchmark ran.

Her footnote should credit Anthropic-internal runs, give the run date, and state the price basis. She should check each reference for exceptions: the Claude Sonnet 5.5 figures from September 24, 2026, for example, use that model's current cache-read price instead of its launch price.